**Q: I've sized markets before. What does Anthropic's Founder's Playbook actually recommend for market research at the Idea stage?**

It begins with inputs: the guide says Claude Cowork can extract relevant information and figures from dense industry reports, analyst filings, and market research documents, which then serve as context for Claude's analysis. The exercise has three parts. First, build TAM/SAM/SOM market-size models from publicly available data and pressure-test the assumptions behind them. Second, determine whether the market is expanding, consolidating, or mature, since that influences your thinking on timing and differentiation. Third, map the buyer landscape by working out who holds budget, who influences decisions, and whether those are the same person.